The Qrp plugin for Claude, a local cryptographic inventory in the Claude marketplace, is made up of two components. The first shares the plugin's name, Qrp, and is marked in the listing as running on the user's computer. The second is pqc-scan, which the listing describes as inventorying the cryptography in a codebase that a quantum computer would break.